**Q: How strict does my TypeScript setup need to be for an MCP server built with Anthropic's mcp-builder skill?**

Strict mode should be on. The mcp-builder skill in the anthropics/skills repository includes a Node/TypeScript MCP Server Implementation Guide, written for v1 of the TypeScript SDK (`@modelcontextprotocol/sdk`), and its quality checklist asks for strict TypeScript to be enabled in tsconfig.json. The requirement appears twice, once under TypeScript quality and again under project configuration. Alongside it, the checklist wants a TypeScript interface defined for every data structure the server uses. The guide is meant only for projects that already depend on v1; new servers should follow the v2 guide.